**Worked example: sizing latency changes for a Claude API agent with no logs**

A developer wants to speed up a research assistant built on the Claude API. The cheapest evidence would be the application's timing logs, but it keeps none. The next source, the code, is also unbilled. The third, a timed baseline run, is billed and has not been approved, so the analysis starts from the code.

Reading the request builder and the agent loop turns up facts that logs would not have shown anyway. Every call resends a long, uncached system prompt. A task takes several model calls, with independent read-only tool calls run one after another between them. The final answer isn't streamed, and the user stares at a spinner until it is complete.

From that shape the developer writes a short list of levers, the kinds of change worth trying, each with its reason:

| Lever | Reason | Estimated size |
|---|---|---|
| Prompt caching | A long prompt is read again on every call | Largest |
| Concurrent tool calls | The read-only calls are independent | Medium |
| Streaming | A person is watching the screen | Small for total time |

The streaming row carries a note that it reduces the wait the user feels more than the total duration. The sizes are this developer's estimates for this application, and no seconds appear because only timing can produce them. Once a billed baseline run is approved, measured seconds can replace the relative labels.

Other levers are left off deliberately. Most don't earn a place on a given workload, and three entries with reasons serve the developer better than a complete inventory.